Fatima's Windows laptop is new and fast, yet Claude Code crawls on it. She runs the tool in WSL, the Linux environment on Windows, and her web project sits on the Windows drive, which WSL reaches through a path starting with `/mnt/c/`. A colleague has suggested buying more memory.

The location of the repository is the first thing to check. Reading Windows files through `/mnt/c/` carries a known performance penalty for Claude Code on WSL. The remedy is to keep the repo in the WSL filesystem, under `~/`, and start Claude Code there:

```bash
mv /mnt/c/projects/shop ~/shop
cd ~/shop
claude
```

The difference in speed after the move is dramatic.